**How to connect Claude Code to Unreal Editor with the Unreal Engine Skills plugin**

The Unreal Engine Skills plugin for Claude Code talks to Unreal Editor over the Model Context Protocol (MCP). Two things have to happen on the editor side before any request can be made.

1. In Unreal Editor, make sure that two editor plugins are enabled: `ModelContextProtocol` and `AllToolsets`. Both are needed.
2. Start the MCP server by entering this command in the console:

```
ModelContextProtocol.StartServer
```

3. Once connected, describe the work to Claude in ordinary language.

The plugin's marketplace listing offers five sample requests for that third step:

- "Spawn a BP_Enemy at the player start location"
- "Create a new material instance from M_Base with roughness set to 0.3"
- "Add a Niagara emitter to the campfire actor"
- "Set up a montage in Sequencer for the intro cutscene"
- "Run the automation tests for the inventory system"

These samples show only part of the range. The same connection lets a Claude Code user edit blueprints, build UI widgets, set up Control Rigs and wire up Gameplay Ability System logic. It also covers the general tasks behind the five samples, which are spawning actors, authoring materials, configuring Niagara VFX, scripting Sequencer animations and running automation tests. All of this work is requested from the terminal, and the plugin carries it out in Unreal Editor.